**Pratham and the grading bottleneck**

Pratham ranks among the largest education nonprofits in the world. A Claude customer case study describes it as founded 30 years ago in India and as reaching millions of children each year, with programs that run from early literacy to vocational training. Those programs operate in nearly every Indian state, and more than 30 countries have adopted them. The case study also reports outside evidence for the approach: more than 10 randomized controlled trials, some of them conducted by MIT's J-PAL, have validated Pratham's methods, and the World Bank has recognized the Pratham method as one of the best investments in education.

Even at that scale, Pratham lacked enough people to grade practice exams. The shortage was especially visible in Second Chance, a program for young women who dropped out of school and are preparing for India's 10th-grade board exam. Many jobs require that credential, and the women in the program have no access to trained subject-matter instructors. Nishant Baghel, Pratham's Director of Technology Innovations and a visiting scientist at MIT Media Lab, described the problem this way: "These women didn't get a chance to practice the exam enough times because we didn't have enough people to grade all those answers."

Pratham's response was the Anytime Testing Machine, or ATM, an end-to-end system for practice assessment that uses Claude on the Claude Platform. The ATM relies on Claude for four jobs:

1. generating questions aligned to the curriculum;
2. digitizing students' handwritten answers;
3. grading those answers against structured rubrics;
4. delivering personalized feedback.